# Speculative Prompt Caching: Moving Cache Creation Out of the User's Wait

Time-to-first-token (TTFT) is the delay between sending a request and receiving the first piece of the response. Speculative prompt caching, a pattern for the Claude API described in the Claude Cookbook (published May 15, 2025), shortens that delay by filling the prompt cache before the user has finished writing a question.

Consider what happens with standard prompt caching when a large context is sent for the first time. The user types, presses submit, and only then does the API begin work. That single request has two jobs: it must load the context into the cache and it must generate the answer. With a large context, the user sits through both, so TTFT is long.

The speculative version splits those jobs apart. As the user begins typing, the application sends a warming request that holds the large context in a content block marked with `"cache_control": {"type": "ephemeral"}` and sets `max_tokens` to 1. The single output token is not used; the purpose of the call is to create the cache entry. Because it runs in parallel with the typing, the time spent creating the cache is effectively hidden. When the question arrives, the real request reads the context from the warm cache.

The Cookbook's Python demo, whose code sets the model to `claude-sonnet-5-5`, used about 150k tokens of SQLite b-tree code as context and recorded these timings:

| Measure | Standard caching | Speculative caching | Improvement |
|---|---|---|---|
| Time to first token | 20.87 s | 1.94 s | 90.7% |
| Total response time | 28.32 s | 8.40 s | 70.4% |